A team making a museum exhibit-planning tool keeps a spreadsheet of every connection it has ever set up between Claude Platform and its private collections server. A developer started the sheet because he assumed that retired connections vanish from the Claude Console.

They do not vanish. These connections are MCP tunnels, a research preview feature that carries traffic to MCP servers inside a private network, and retiring one is called archiving. Archived tunnels remain visible in the Console when the list is filtered accordingly.

He can open the **MCP tunnels** page at `platform.claude.com/workspaces/default/resources/mcp-tunnels`, select the relevant workspace in the sidebar's workspace picker, and filter the list by **Archived** or **All**. Either filter shows tunnels that were archived. Appearing in the list does not make such a tunnel usable: archiving is permanent, and an archived tunnel no longer accepts connections.